A quoting tool needs details that only the customer can supply. In Anthropic's Python support chatbot for the Claude API, the `get_quote` tool requires five inputs, listed in its `input_schema`:

```python
"required": ["make", "model", "year", "mileage", "driver_age"],
```

The prompt therefore includes a sample conversation in which the assistant asks for the vehicle's make, model, year and mileage and the primary driver's age. It promises a personalized quote from the tool after the customer answers. That exchange is `<example 5>` in the Acme Insurance `EXAMPLES` string.